Teams shipping a native Zoom SDK on four platforms can keep the implementations aligned under one auth/version strategy. Android, iOS and macOS appear for both SDKs, and the fourth platform differs: Unreal for the Meeting SDK and Unity for the Video SDK. The partner-built Zoom plugin for Claude handles this with `zoom-meeting-sdk` or `zoom-video-sdk`, each alongside platform skills. Its `zoom-general` skill, in the anthropics/knowledge-work-plugins repository, titles the scenarios Native Meeting SDK Multi-Platform Delivery and Native Video SDK Multi-Platform Delivery.